**Exercise set: message types in the Anthropic Python SDK v2**

Version 2.0.0 of the `anthropic` package, the first to use Claude API version `2026-10-21`, turns `anthropic.types.MessageParam` from a single `TypedDict` into a union of `UserMessageParam`, `AssistantMessageParam` and `SystemMessageParam`. `anthropic.types.beta.BetaMessageParam` likewise becomes a union of `BetaUserMessageParam`, `BetaAssistantMessageParam` and `BetaSystemMessageParam`. The fields and values in the requests the SDK sends are unchanged. For each snippet, decide whether it is fine, fails at runtime, or fails type checking only.

```python
# 1
history: list[MessageParam] = [{"role": "user", "content": "Hello"}]

# 2
message = MessageParam(role="user", content="Hello")

# 3
class TaggedMessage(MessageParam):
    tag: str

# 4
def to_message(role: Literal["user", "assistant"], text: str) -> MessageParam:
    return {"role": role, "content": text}

# 5
def content_of(message: BetaMessageParam):
    return message["content"]
```

**Answers**

1. Fine. The name still works in annotations, and dict literals need no change.
2. Runtime failure. Calling the union raises a `TypeError`, and a type checker flags it as well. Write `message: MessageParam = {"role": "user", "content": "Hello"}`.
3. Runtime failure, again a `TypeError`. Subclass one role's type, such as `UserMessageParam`.
4. Type checking only. A `role` that can hold more than one value matches no member of the union. Return `{"role": "user", "content": text}` when `role == "user"`, and `{"role": "assistant", "content": text}` otherwise.
5. Type checking only. Pyright reports the lookup because `content` is optional in `BetaSystemMessageParam`. Use `message.get("content")`, or first confirm that `message["role"]` is not `"system"`.

A related beta typing rule: `clear_at` and `output_config` are keys of `BetaSystemMessageParam`, so user and assistant messages can't have them.